A sales manager in Chicago asks Claude for last month's team activity, and the clocks changed partway through that month. He wants the counts to follow his calendar.

The manager-report skill in the Common Room plugin (Anthropic's knowledge-work-plugins repository) passes `time.timeZone` with the user's zone. For calendar periods such as "this week" or "last month", it uses `start` and `end` with the zone's offset at each edge, and the end is exclusive. Across a daylight-saving change the two offsets can differ, which is the case for his month.

Had he asked for a rolling window, Claude would use `range` with a value such as `P7D` or `P30D`. The maximum is one year. When no period is named, the default is the last full week, Monday to Monday, because managers think in weeks.